What should a client do when the Claude Tag API returns an error code it has never seen? It should fall back on the response's HTTP status, which is the rule for any unlisted code in this beta for Claude Enterprise organizations. For the listed codes, the status follows the category. A `403` goes with the access errors, such as `api_key_scope_missing`. A `400` goes with the settings and channel errors, such as `environment_archived`. One member of that second category breaks the pattern: `environment_not_found` comes back as `404`.